**Where tool output goes in a Claude message history**

After a server runs a function that Claude requested, the output has to enter the conversation before the application calls Claude again. In a tool-use loop for Claude on Google Cloud's Vertex AI, the application first appends the response that Claude gave and then appends the tool result blocks holding the function output. The response takes the `assistant` role. The results come from the server, and they take the `user` role. For a list of result blocks in Python, the appended entry has this shape:

```python
user_message = {
    "role": "user",
    "content": tool_result_blocks
}
messages.append(user_message)
```